photos-for-options belongs to the Bulk Photo & Video Upload for Etsy plugin in the Claude marketplace. The skill links listing photos to Etsy options such as colours or styles, so that buyers see the right picture when they choose an option. It is intended for a seller who wants variation photos or a photo for each colour.